A .NET library that integrates with the core abstractions in `Microsoft.Extensions.AI.Abstractions` can work with the Claude API through the Anthropic C# SDK. Both `AnthropicClient` and `Anthropic.Services.IBetaService` can be used this way, and the MCP C# SDK (`ModelContextProtocol`) is one example of such a library. What makes it possible is the Anthropic SDK's implementation of the `IChatClient` interface.